`temporal-ops` is the operations skill in the Temporal plugin for Claude. It administers and diagnoses running Temporal Cloud or self-hosted Temporal Server environments, and it does so through two CLI (command-line interface) tools, `temporal` and `tcld`. Its description states that it does not cover SDK code. Among the operations listed for it are namespace CRUD (create, read, update, delete), Cloud capacity/APS and API-key rotation.